The Primary Owner of a health plan's Claude Enterprise organization opens Organization settings > Data and privacy, reaches HIPAA Compliance, and finds that the button he needs is gray and won't respond. He has already reloaded the page twice.

Some Enterprise organizations can't enable HIPAA from organization settings. When "Enable" is grayed out, the Primary Owner should hover over it, which shows what to do next. If the message says to contact Anthropic Support, he reaches out to Support and requests HIPAA. Sending that request doesn't switch anything on. HIPAA isn't enabled until a checkmark appears in the HIPAA Compliance section of organization settings, confirming that the organization is configured to process protected health information (PHI) through Claude in accordance with HIPAA.